Hannah has finished both halves of a small project: a server file and an HTML page with a TypeScript module. She develops on a Mac, her teammate uses Windows PowerShell, and both need the command for a first test run.

Their project is an MCP App, an interactive UI served by a Model Context Protocol server. In the standard setup, `package.json` defines `build` as `vite build` and `serve` as `npx tsx server.ts`. Testing means building the UI and then starting the local server. On macOS or Linux:

```bash
npm run build && npm run serve
```

In Windows PowerShell, a semicolon separates the commands:

```powershell
npm run build; npm run serve
```

With the default configuration, the server is available at `http://localhost:3001/mcp`. Seeing the UI render still requires an MCP host that supports MCP Apps.